A 113% increase in developer adoption of AI tools, reached within 2 months, is one of the headline results in a Claude customer case study. The same case study notes that a team Slack channel devoted to AI experimentation went from 30 to 130+. Both numbers describe internal adoption at Vanta, the cybersecurity company that uses Claude for compliance remediation.